The Didit MCP server, a Model Context Protocol server for identity verification and fraud screening, lists tools for alerts and branding in the Claude marketplace, along with three more for which the names are `didit_analytics`, `didit_audit_log_list` and `didit_context_get`. The first two names below are the alert tools, and the last two are the branding tools:

```
didit_alert_configure
didit_alert_list
didit_branding_get
didit_branding_update
```